**Q: In one Claude stream the thinking-drop report showed up twice, at the start and at the end. In all the others, only once. Bug?**

Both cases are expected. When you stream from the Claude Messages API with the beta header `thinking-binding-controls-2026-08-01`, the `input_transformations` array, which lists replayed `thinking` blocks that were dropped or failed the preserved-thinking check, arrives on the `message` object of the `message_start` event. The final `message_delta` event carries it again in just one situation: after a server-side model fallback that happened mid-stream. The stream that showed it twice had such a fallback. Read the array from `message_start` on every stream, and treat its presence in the final `message_delta` as conditional.